**My editor left a pile of margin notes and suggested edits on my Google Doc, which also has a few screenshots in it. I heard Claude only gets the body text. True?**

Only partly. Claude can see both comments and suggestions in Google Docs, so it can read and work with your editor's notes and proposed edits. The screenshots are a different matter, because Claude can't see images in a Google Doc. When it reads a Google Drive file, it extracts text content, and images embedded in the document are not processed.